**Q: CloudTrail field and value that identify Anthropic using our KMS key? EFS workspace.**

The field is `userIdentity.invokedBy`, and the value is `aws-external-anthropic.amazonaws.com`. For Enterprise Frontier Safeguards (EFS, in beta) on Claude Platform on AWS, that value is the AWS service principal that your customer-managed key's policy allows.

Once the key takes effect, AWS CloudTrail shows `Encrypt` or `Decrypt` calls on it. Set aside the calls that your own team made. Every remaining call should show `aws-external-anthropic.amazonaws.com` in `userIdentity.invokedBy`. If you find another caller, contact your Anthropic account team. The check for your S3 bucket works differently: there you compare `AssumeRole` calls with the Anthropic AWS account that your setup file named.